`anthropic-java-detekt-rules`, the custom detekt rule module in the anthropics/anthropic-sdk-java repository, gains a new rule in five steps:

1. Write the rule class as `src/main/kotlin/com/anthropic/detekt/YourRule.kt`.
2. Register it in `AnthropicRuleSetProvider.kt`.
3. Add a default entry in `src/main/resources/config/config.yml`.
4. Enable it in `config/detekt/detekt.yml`.
5. Add a test in `AnthropicRulesTest.kt`.

Once those are done, the contributor runs `./scripts/detekt-baseline`, which regenerates the `config/detekt/baseline-*.xml` files, and commits the updated baselines.